**Q: We run Managed Agents from C# and are still on SDK 12.51.0. What would we gain by moving up to 12.56.0?**

Three releases of the Anthropic C# SDK in that range stand out for Managed Agents:

- **12.52.0 (2026-09-30)** added a refusal stop reason and `stop_details` to session idle events. It also added repository error types to session errors.
- **12.55.0 (2026-10-09)** added workflows, multiagent configuration and thread status filtering.
- **12.56.0 (2026-10-14)** added `execution_identity` to agents.

If your goal is to tell that a session went idle because of a refusal, or to distinguish repository failures among session errors, 12.52.0 covers it. Workflows and multiagent setups need 12.55.0, and `execution_identity` needs 12.56.0.